Ingrid spent an afternoon customizing keys for reviewing code changes in Claude Code. She put bindings such as `diff:nextFile` in a `DiffDialog` block of `~/.claude/keybindings.json`, ran `/diff`, and saw no effect.

The cause is which interface `/diff` opened. The actions in the `DiffDialog` keybinding context reach only Claude Code's earlier diff viewer. While the built-in `cc-plugin-diff` mod is enabled, `/diff` opens the diff dialog instead, and those actions don't reach it.

Two conditions bring up the earlier viewer. The `cc-plugin-diff` mod must be disabled in `/plugin`, and Claude Code must be running outside fullscreen rendering. Ingrid opens `/plugin`, disables `cc-plugin-diff`, and runs `/diff` outside fullscreen rendering, where her bindings take effect. In fullscreen rendering, `/diff` opens a diff panel, which is a different interface with its own actions.